**`Stop` and `SubagentStop` callback timeouts (Claude Agent SDK)**

A `Stop` or `SubagentStop` hook callback that times out in the Claude Agent SDK counts as returning no decision. The agent or subagent stops as if that callback had allowed it to, and a decision from another hook on the same event still applies. Before Claude Code v2.1.273, the timeout counted as a failed hook run, and Claude Code discarded the decisions that the other hooks on the event had returned.